A security reviewer at a bank's engineering group spots a possible back door in Claude Code. If a personal plugin cannot approve a call at the permission check, could it wait and approve the call a step later, when auto mode is about to judge it?

The later step is the `tool.judge` event, which fires where auto mode is about to ask its classifier. An allow there could get what `tool.check` held, so the built-in `sec-default` mod guards it under the same `allowModsToOverrideDenyRules` option and by the same two runs: one with the chain as it is, and one with the person's plugins left out.

A person's plugin's allow never takes the classifier's place. This holds at a dialog too, because the event does not say what stands behind the ask that brought the call there, such as a server's ask rule or a classic hook's ask.